**Our two Claude Console apps have different billing scopes. The older has `org:billing_attribution` and the one we registered recently doesn't. Why?**

The difference comes from when each app was created. In Linked billing, the beta Claude Platform feature that lets customers pay for Claude usage in your product through their own Claude organization, `org:billing_attribution` is a deprecated OAuth scope. An app registered before `billing:attribution` existed can still carry it, which explains your older app.

Check which scope each customer of the older app approved. Anyone who approved nothing but the deprecated scope holds no token of their own and can be billed only as the app's operator service account. Also be careful on the **Permissions** tab: once you remove `org:billing_attribution`, you can't restore it.